**Q: What can a Claude Managed Agents agent actually do out of the box? Is there a built-in set of tools, or do I write them all myself?**

There is a built-in set. Claude Managed Agents, the hosted service where Anthropic runs the agent loop and the sandbox, ships a prebuilt toolset whose type is `agent_toolset_20260401`. It holds eight tools: `bash`, `read`, `write`, `edit`, `glob`, `grep`, `web_fetch` and `web_search`. You add it to the agent config, the reusable and versioned definition that covers the agent's tools, skills, model and system prompt. Two of the eight, `web_fetch` and `web_search`, are the web tools, and the recommended starting point is to enable the toolset with those two switched off until the job calls for them.